**Our AWS admins are slow to approve `sts:GetWebIdentityToken`. Can my EKS pods reach Claude another way?**

Yes, pods have a second Workload Identity Federation path that skips the STS call. Kubernetes natively projects an OIDC-compatible service-account token onto disk inside the pod, and the Anthropic SDK reads it from a file path. Compared with the recommended STS path, this one has two fewer AWS configuration steps.

It also has requirements of its own. The EKS cluster needs an IAM OIDC provider enabled, and you need `kubectl` access to the cluster. The projected token works only inside a pod, so any Lambda function, ECS task or EC2 instance that calls the Claude API through federation still uses the STS path.